Whether the Anthropic SDK for Java keeps working for downstream consumers is tested in three ways. A Kotlin consumer is compiled with the Kotlin 1.8.20 compiler and then run, a Java consumer is executed on a real Java 8 runtime, and shrinking checks are performed with ProGuard/R8. In the anthropics/anthropic-sdk-java repository, all three belong to the `anthropic-java-ecosystem-test` module.